A marketing analytics dashboard is moving its Claude calls to Amazon Bedrock's `bedrock-runtime` endpoint. Three nightly jobs sit on the migration checklist: one submits thousands of ad-copy rewrites in bulk, one refreshes a dropdown of model names, and one pulls spending figures for a chart.

None of the three can be pointed at this endpoint. They depend on Message Batches, the Models API and the Usage and Cost API, and `bedrock-runtime` does not support those API endpoints. The Admin API and the Compliance API are unsupported as well, which brings the list to five.

The Messages API is supported, so the bulk job can be rewritten to send each rewrite as an individual request. The dropdown and the spending chart need data from somewhere other than the Models and Usage and Cost endpoints.